**How do I archive a compromised MCP tunnel, and can I undo it?**

*I'm an Owner in Claude Enterprise. I figured I'd archive the tunnel now and restore it once security clears us.*

Restoring isn't possible, because archiving is permanent. You will add your connectors again afterward, with new URLs.

Unless the tunnel is already archived, go to **Organization settings > Tunnels** (https://claude.ai/admin-settings/tunnels), open the tunnel's three-dot menu, and select **Archive**. This closes the tunnel's connections. Tell the engineer who runs the stack right away, since they stop the stack only after the archive.

If the only possible compromise is an Owner's account, check each tunnel before archiving, and archive only one that has an unknown certificate or token.